Which drafts are still stored, and when was each one made? The developer of a choir's concert-program generator has tracked this in a hand-kept notes file, and it stopped matching reality months ago.

The Claude Files API, which also serves documents produced by Agent Skills, can report the inventory. In the Python SDK, `client.files.list()` is iterated with a `for` loop over all files, and every item exposes `filename` and `created_at`. Removal is a separate call, `client.files.delete`, which takes the file's ID.

```python
client = anthropic.Anthropic()

for file in client.files.list():
    print(f"{file.filename} - {file.created_at}")

file_id = "file_011CNha8iCJcU1wXNR6q4V8w"
client.files.delete(file_id=file_id)
```

The loop prints a name and creation time for each file. The last line deletes the one outdated program whose ID was supplied.